**Q: After `ant auth login`, do I still have to hand credentials to the Anthropic SDK myself? I also have an old `ANTHROPIC_API_KEY` exported in my shell, which I assume the login overrides.**

Normally there is nothing to pass. Once you have signed in with `ant auth login`, both the Anthropic SDK and the `ant` CLI use your signed-in credentials automatically for the Claude API.

Your assumption about the old key is mistaken, though. The automatic use of the sign-in holds only when the `ANTHROPIC_API_KEY` environment variable is not set, and the SDK and CLI read that variable automatically. If you want your CLI sign-in to be used, make sure the variable isn't set in the environment where your code runs.